An agent that helps a catering company plan menus starts every session without the client preferences it learned earlier, so Jonas stores notes in his own database and pastes them into each new session from his Ruby code.

Memory for Claude Managed Agents is the feature to look at. The Anthropic Ruby SDK added it as a public beta in version 1.36.0, released on 2026-04-23. Later, version 1.55.0, released on 2026-07-02, added the `agent-memory-2026-07-22` beta header.

Jonas needs 1.36.0 or later for the Memory public beta, and 1.55.0 or later if he wants an SDK that includes the `agent-memory-2026-07-22` header value. The date inside that value is July 22 even though the release that added it came out on July 2, so he should copy the identifier exactly as written.